A DevOps engineer sorts `~/.claude/` by size and stops at three folders she doesn't recognize: `paste-cache/`, `uploads/`, and `session-env/`. She often pastes logs into Claude Code, works through Remote Control, and maintains hooks, the scripts Claude Code runs at specific points in a session.

Each folder supports one of those habits. Deleting `~/.claude/paste-cache/` loses the pasted text in prompts she recalls later. Deleting `~/.claude/uploads/` loses the attachments that past Remote Control sessions refer to by path. Deleting `~/.claude/session-env/` loses the environment variables that hooks saved for each session through `CLAUDE_ENV_FILE`.

All three are application data that she may remove manually. If she never revisits old Remote Control sessions but does recall prompts containing logs, she can clear `uploads/` and keep `paste-cache/`.